The gap-surfacer skill in Anthropic's claude-for-legal regulatory-legal plugin reads `## Matter workspaces` in the practice-level CLAUDE.md. If `Enabled` is `✗`, the default for in-house users, it uses practice-level context and the matter machinery stays invisible. If workspaces are enabled but no matter is active, it asks the user to run `/regulatory-legal:matter-workspace switch <slug>` or say `practice-level`. It loads the active matter's `matter.md` for context and overrides, and writes outputs to:

```
~/.claude/plugins/config/claude-for-legal/regulatory-legal/matters/<matter-slug>/
```

Another matter's files are never read unless `Cross-matter context` is `on`.